**Q: Do tools I've already withdrawn still count against the cap on tools defined mid-conversation with Claude?**

The caps measure what is still available, not everything ever sent. For tools defined after the first user message on the Messages API (by-value definitions under the `inline-tools-2026-09-15` beta header), two limits apply after any message in the conversation:

- At most 10,000 of those tools can be available.
- Their definitions that are still available can total at most 4 MB (4,194,304 bytes).

Exceeding either returns a 400 error with `error.details.error_code` set to `available_tools_limit_exceeded`. Since the limits hold after any message, withdraw old tools with `tool_removal` blocks before crossing the line, not afterward. The same code also covers more than 10,000 available deferred tools and rendered tool text over 4 MB. The beta runs on models that support mid-conversation system messages, such as `claude-opus-5-6`.